**Checklist: a quarterly audit of an application that calls several Claude models**

Suppose an application on the Claude API sends some requests to Claude Opus 4.8 and others to Claude Sonnet 5.6 and Claude Haiku 5.5. These steps keep its records current.

1. **Write down each model in use.** For Claude Opus 4.8 on the Claude API, the model ID is `claude-opus-4-8`.

2. **Check all of them against one lifecycle page.** "Model deprecations", at https://platform.claude.com/docs/en/about-claude/model-deprecations, lists lifecycle status and retirement commitments across every Claude model, so the Opus, Sonnet and Haiku entries can be filled in during one visit. Claude Opus 4.8 is Active (legacy), with retirement not sooner than May 28, 2027.

3. **Send naming questions elsewhere.** If the audit raises doubt about how an ID, an alias or a pinned snapshot works, "Model IDs and versioning" is the page that explains it. Its job differs from that of "Model deprecations", which reports where a model stands in its lifecycle and what retirement commitment applies.

4. **Refresh the cost estimate.** The complete price list is the Claude Platform Pricing page, https://platform.claude.com/docs/en/about-claude/pricing, which includes prompt caching rates and the batch discount. Batch API requests are 50% off. Look up cache reads per model: they cost 10% of the base input price on Claude Opus 4.8 ($0.50 per million tokens) and 5% on Claude Sonnet 5.6.

5. **Consider the current Opus model.** Claude Opus 4.8 is still available, but Anthropic suggests considering a migration to Claude Opus 5.6, priced at $4 input and $20 output per million tokens against $5 and $25 for Claude Opus 4.8.